**Getting the most output from a big prompt in one Python call**

Suppose a prompt takes up most of the context window of `claude-opus-5-6` and the application wants whatever output still fits, without streaming. The Anthropic Python SDK demands streaming once `max_tokens` goes above about 21k, so 20000 is a workable request. If the window fills before that count, the Claude Messages API returns a valid but limited response marked `model_context_window_exceeded`.

```python
response = client.beta.messages.create(
    model="claude-opus-5-6",
    max_tokens=20000,  # under the ~21k streaming threshold
    messages=messages,
)

if response.stop_reason == "model_context_window_exceeded":
    print("Output was limited by the context window")
```